**Q: Each chat in the assistant-ui × Claude Managed Agents quickstart is its own session. Can the analyst carry over what it learns about a dataset?**

It can with the memory store extension, one of the add-ons that the quickstart's CLAUDE.md (in `managed-agents/assistant-ui` of anthropics/claude-quickstarts) suggests once the base app works. You attach a memory store as a resource when the session is created:

```
resources: [{ type: "memory_store", ... }]
```

With that attached at session create, the spreadsheet analyst remembers per-dataset conventions across chats. The `...` stands for the remaining fields, whose exact shape the project says to take from the `/claude-api` skill's `shared/managed-agents-*.md` docs.